**What do I need to start a session in Claude Managed Agents, and which version of my agent will it run if I just pass the ID?**

CreateSession in the Managed Agents beta has two required fields, `agent` and `environment_id`. A bare string ID in `agent` is shorthand for that agent's latest version:

```json
{ "agent": "agent_abc123", "environment_id": "env_abc123" }
```

To run one particular version, pass an object with `type`, `id` and `version`:

```json
{
  "agent": { "type": "agent", "id": "agent_abc123", "version": 4 },
  "environment_id": "env_abc123"
}
```

Both requests name the environment the same way, by an ID such as `env_abc123`.